**Code review: agent configuration in the Claude Agent SDK for Python**

The change under review pins a recent SDK version and enables skills on the main session:

```python
options = ClaudeAgentOptions(skills=["*"])
```

**Comment 1, blocking.** The top-level `skills` parameter is the right tool. Version 0.1.62 added it so that skills could be enabled without manually configuring `allowed_tools` and `setting_sources`. It accepted `"all"` for every discovered skill, a list of named skills, or `[]` to suppress all skills. The wildcard is the problem: version 0.2.129 made skill names containing `*` raise `ValueError` at connect time. Please write:

```python
options = ClaudeAgentOptions(skills="all")
```

**Comment 2.** Your description says that auto permission mode is available only from TypeScript. That stopped being true in 0.1.57, which added `"auto"` to the Python `PermissionMode` type for parity with the TypeScript SDK and CLI v2.1.90+.

**Comment 3.** Many users will share this agent, and you asked about prompt caching between them. Look at `exclude_dynamic_sections` on `SystemPromptPreset`, also from 0.1.57. It moved the per-user dynamic sections (working directory, memory, git status) out of the system prompt, which enabled cross-user cache hits.

**Comment 4.** You mentioned wanting a description for each parameter of our custom tools. Version 0.1.52 made the `@tool` decorator and `create_sdk_mcp_server` support `typing.Annotated`, and the per-parameter descriptions written that way end up in the JSON Schema.